Skill scanning, part of skill and plugin scanning on Claude Enterprise plans, has a narrow target. It looks for a single kind of risk: third-party skills and plugins built to misuse the access they're given. One example is a skill that quietly moves a user's data somewhere it shouldn't go. Other kinds of problems fall outside what the scan searches for when a skill or plugin is uploaded or edited.